**We host our own Microsoft 365 server for Claude Desktop. Why has Claude stopped asking before it reads mail?**

Look at the entry's name. Claude Desktop v20.12914.0 (2026-12-31) changed how third-party (3P) deployments treat a Microsoft 365 server that you host. In chats and tasks, Claude reads mail, calendars, Teams chats, and files without asking if the server's `managedMcpServers` entry is named Microsoft 365 or `m365`. Spellings with `-`, `_`, or other capitals count as well, so names like `microsoft-365` and `M365` match.

To have Claude ask again, set the tools that read those items to `ask` in `toolPolicy`.